# Emptying an operator's approval queue when a job is called off

Consider an operations console built on Claude Managed Agents (beta). The agent starts dynamic workflow runs, whose threads do the work in phases. Those threads put two kinds of item in an operator's queue: tool calls asking for confirmation, and allowed custom tool calls, which the console's own code executes and answers.

When the operator calls the job off, the console sends `user.interrupt`. The queue should stay on screen, because a run thread's call might still be waiting and each one needs an answer.

**Items asking for confirmation.** The cancel action denies the call.

**Allowed custom tool calls.** The cancel action returns a result with `is_error` set to `true` and a text in `content` explaining why, such as "Cancelled: the operator called off this job."

The queue comes first because of how runs are stopped. An interrupt leaves every run open, and no other client event ends one. The console has to ask the agent through a `user.message`:

```text
Stop all of your workflow runs.
```

While the session is `idle` with `requires_action`, the state in which a thread waits on the client, that message returns 400. Sessions using async tools usually accept it, but "usually" is too weak for a cancel feature, so the console answers the waiting calls before sending.

Once the message is accepted, the console watches each run's `workflow_run.status_ended`. A run the agent stopped shows `result.type: "stopped"`, and the console can then mark that run as cancelled.